**I'm on the Claude Help Center. How do I actually message Support about my API problem?**

I've been clicking around the articles for a while now, and honestly I can't spot a contact form anywhere. Am I missing something obvious?

Look at the bottom right of the Claude Help Center. A message icon sits there, and clicking it is how Claude API users contact Anthropic's Support team from the Help Center. If you happen to be signed in to your Claude Console account instead, you can reach the same Support team from there by clicking your initials in the lower left corner and then selecting "Get help."